Duration, tokens, success/error, and tool calls are config metrics that LaunchDarkly can record once a codebase has been instrumented for them. When the codebase already exists, Claude can add that instrumentation using a skill from the LaunchDarkly plugin in the Claude plugin marketplace. The skill for this job is `built-in-metrics`.